# How the privacy-legal plugin learns a privacy practice

The privacy-legal plugin in Anthropic's GitHub repository anthropics/claude-for-legal includes a skill called cold-start-interview. It interviews the user about their privacy practice and records the result in a CLAUDE.md file that serves as the team's practice profile.

## What the interview is for

The skill sets out to learn how one particular privacy team works. It wants to know which regulations actually apply to the team, what the team will and won't agree to in a data processing agreement (DPA), and what a good privacy impact assessment (PIA) looks like at that company as opposed to anywhere else. Its reasoning is that privacy practices differ widely between companies. In the skill's words, "A B2B SaaS processor has almost nothing in common with a consumer app controller." For that reason the interview establishes which kind of company it is dealing with before anything else.

## The three seed documents

Claude is instructed to read three documents supplied by the user: the privacy policy, given as a URL or a file, the DPA template, and one reference PIA. From these it extracts the policy commitments, the DPA positions and the PIA structure. For the DPA positions it also notes deltas versus the stated positions.

## Where the profile goes

The finished profile is written to `~/.claude/plugins/config/claude-for-legal/privacy-legal/CLAUDE.md`, and any missing parent directories are created. The template at `${CLAUDE_PLUGIN_ROOT}/CLAUDE.md` supplies the section scaffold. Keeping the profile in that file means every other skill in the plugin reads from the same understanding of the team. Once the file is written, the skill has Claude show a summary and offer a first task.